Consider an application whose own code doesn't build the `messages` array, that has no router or fallback moving conversations between models, that doesn't use `computer_20251124` outside Amazon Bedrock, and that doesn't use the advisor tool with a Claude Fable 5.2 executor (the model receiving advice). When it migrates from Claude Fable 5.1 to Claude Fable 5.2, none of the four setup-dependent review items apply. One item remains regardless of setup: rerun your evals.